**A PHP tutorial I'm following attaches a beta flag to every Claude file upload. Is that tutorial out of date?**

Yes. The Claude Files API, which stores a file you upload so that messages can point to it by ID, is out of beta. In the Anthropic PHP SDK you reach it through `$client->files` and send no beta header at all. Check your installed SDK first, because this form needs version 0.43.0 or later.

```php
use Anthropic\Core\FileParam;

$file = $client->files->upload(
    file: FileParam::fromResource(fopen('upload_me.txt', 'r'), contentType: 'text/plain'),
);
```

The flag in your tutorial is most likely `files-api-2025-04-14`, the old beta header. Code that still sends it can be migrated off it and onto the headerless `$client->files` calls.